**Briefing: the Harness plugin for Claude**

Harness is a plugin in the Claude marketplace, found at claude.com/marketplace/plugins/harness. Its tagline reads "Build, Ship and Secure your apps on Harness Platform," and its marketplace page carries an "Add to Claude" link.

**What a user can ask for.** The Claude marketplace listing for Harness names four requests that a user can put to Claude:

- ship a build
- trace a failed deployment
- toggle a feature flag, which is a switch that turns a piece of functionality on or off
- check cloud costs

According to the listing, Claude acts directly on Harness in these cases, with "no tab switching required." The user makes the request in the conversation with Claude and does not need to move to another tab to get the work done.

**How far it reaches.** The listing says that the plugin covers numerous resource types, all through conversation, and it gives no exact count of them. It places them in four areas: CI/CD, GitOps, security and FinOps. CI/CD is short for continuous integration and continuous delivery or deployment, the automated building and releasing of software. GitOps means managing deployments from definitions kept in Git, and FinOps means managing cloud spending.

The statements about direct action and breadth of coverage are the marketplace listing's own claims about the Harness plugin.